Labeling reasoning and answer on separate lines takes one loop over the response blocks when extended thinking is enabled on a Claude API request. A catch-all arm is mandatory in that loop's `match`, because new block variants can be added to the API. In the beta Rust SDK (the `anthropic` crate), the blocks live in `message.content`, and the two variants to handle are `ContentBlock::Thinking` and `ContentBlock::Text`.

```rust
use anthropic::types::messages::ContentBlock;

let message = client.messages().create(params).await?;
for block in &message.content {
    match block {
        ContentBlock::Thinking(block) => println!("Thinking: {}", block.thinking),
        ContentBlock::Text(block) => println!("Response: {}", block.text),
        _ => {} // never drop this arm
    }
}
```